**Code review: a Python helper that plans combination runs**

A test runner for a measured Claude API latency search included this function. A configuration is one model, effort and thinking setting carried forward from the sweep, and a combination is a set of changes enabled together.

```python
def plan(kept, best_config):
    return [(best_config, set()), (best_config, set(kept))]
```

**Trades are mixed in.** `kept` includes changes that cost quality or money. Those are called trades. They stay out of the all-on set and join it singly.

**Combinations are missing.** After "everything off" and "all kept non-trades on", the list needs one more entry per trade and per "can't tell" change (an inconclusive one) still in play.

**Only one configuration runs.** A gain observed on one Claude model is merely an estimate on another, so every combination has to run on each configuration carried forward, with all results in one table. No stack of changes counts until that precise configuration has been measured.

```python
def plan(kept, trades, unsure_in_play, configs):
    core = set(kept) - set(trades)
    combos = [set(), core]
    combos += [core | {c} for c in (*trades, *unsure_in_play)]
    return [(cfg, combo) for cfg in configs for combo in combos]
```

**Still open after the rewrite:**

- The function ignores conflicts. Changes that cannot run together, such as a message thread and the changes it excludes, must be split into alternative combinations and never placed in the same set.
- Per-message effort cannot be copied unchanged across `configs`. Reset it to the levels each configuration accepts before running.
- Changes sized from logs should be filtered out of the inputs, since they aren't crossed.